# How much of the loop do you own? Three levels of control

Tool use with the Claude API is a cycle: Claude asks for a tool, code runs it, and the result goes back. The SDK tool runner (beta) automates that cycle, but the amount of control you keep can vary.

**Level 1: observe each turn.** In Python and TypeScript you iterate over the runner and look at tool results before they are sent. When a message's `stop_reason` is `tool_use`, call `runner.generate_tool_call_response()` in Python or `await runner.generateToolResponse()` in TypeScript. If a result shows an error, raise or throw to stop early, or log it and continue so that Claude deals with it. Without this step, the runner passes tool errors to Claude by default.

**Level 2: advance by hand.** Ruby lets you take a single step and then hand control back:

```ruby
message = runner.next_message
puts message.content

runner.run_until_finished
```

You decide when the step happens, while the runner still maintains the history. The turn's assistant message and tool result are in `runner.params[:messages]` by the time `next_message` returns. Assigning a new value to `runner.params[:messages]` counts as taking over the history only when it is done within an `each_message` or `each_streaming` block.

**Level 3: write the loop.** The manual tool-use loop puts tool calls, tool results, and conversation management in your code. It suits human-in-the-loop approval, custom logging, and conditional execution. For Rust it is the only choice, as the Rust SDK ships without a tool runner.